Losing the ability to receive texts at a registered number blocks sign-in to a Claude account that uses texted six-digit codes, and Support has no way to switch the requirement off for the user. For that reason, the number entered should be a long-term one. It must also be a mobile number from a supported location that accepts text messages, which rules out a landline or a calling-app number. These are the phone requirements of Claude's two-step verification by text message.